The team behind a mobile game calls the Claude API from a data center, a build pipeline and two offices. They want to restrict where their keys work without breaking releases. IP allowlisting (beta) denies covered requests from unlisted addresses across the whole organization, so the preparation is a full inventory of networks.

Before turning it on, the team writes down every network that servers, CI and users connect from, including the one the admin is using at that moment. The inventory covers data centers, CI systems, offices, VPNs, proxies and the workers of any self-hosted sandboxes. Each one needs its public IPv4 and IPv6 addresses.

Developers who work from home or over mobile data need extra thought: those addresses can often change without notice, so an entry that works today may not match later.